Before a transcript line can be quoted on a results page built in addition to `report.html`, it has to have been quoted already in the file that describes a round's change. This holds for eval hillclimbs, in which a Claude app is adjusted and scored over successive rounds. The page documents each of those rounds with its diff and the opening line of that same file, which is named `change.md`.